**We load Compliance API remote transcripts into a database, and our viewer runs `ORDER BY created_at`. Occasionally a reply shows up above its prompt. What should we order by?**

Use the position in which the API returned each message. The remote session messages endpoint for Claude Enterprise already delivers messages in sequence: oldest first by default, or reversed when you pass `order=desc`.

The `created_at` field can't reproduce that sequence. Its values are commit timestamps, which means consecutive messages can share one timestamp or be slightly inverted. Sorting on them is what shuffles your replies and prompts.

A simple fix is to add your own counter column, increment it as you walk through `data` page by page, and have the viewer sort on it. Keep `created_at` for display.